On a whiteboard at a freight brokerage, two boxes wait for an arrow. One is the support ticket system where truck drivers and shippers report problems, and the other is a service that sorts tickets with Claude. The architect has to decide which box the arrow starts from.

That question separates the two Claude ticket routing integrations. In the push-based approach, the support ticket system starts the work: it triggers your code with a webhook event, and your routing service classifies the intent and routes the ticket. In the pull-based approach, your own code starts the work: it runs on a given schedule, pulls the latest tickets and routes them at pull time.

An arrow from the ticket system commits the brokerage to exposing a public endpoint. An arrow from the service commits it to choosing a pull frequency that is neither too high nor too low.